If settling early costs less than litigating, and a company will talk without admitting anything, it needs a reply that is a compromise discussion in substance, because a label alone is not enough. Counsel must research the rule that applies, FRE 408 or the state equivalent, and avoid waiving claims. This is Option C, the settlement response, in the `/demand-received` demand-letter triage skill from the litigation-legal plugin in Anthropic's claude-for-legal repository. It continues in `/demand-intake`, run with `type: settlement-response`.